Sana, a platform engineer, needs to express a conditional rule: two people on a change by default, one when Claude's review comes back clean, and two for the folder that holds the rules.

The Claude Approvals starter policy "Let Claude approve when Code Review passes" encodes this for GitHub pull requests:

```yaml
# .claude/approvals.yml
version: 1
mode: observe
rules:
  - purpose: "A change takes two people. When Claude's review passes, one is enough and Claude approves."
    paths: ["**"]
    verdict: { claude: comments, seats: 2 }
    override:
      - { if: "claude/code_review = pass", verdict: { claude: approves, seats: 1 } }
  - purpose: "A change in a .claude folder takes two people."
    paths: ["**/.claude/**"]
    nested: inherit
    verdict: { claude: comments, seats: 2 }
```

The first rule asks for two people on a change. Its `override` lowers that to one and lets Claude approve when `claude/code_review` reads `pass`. The second rule asks for two people on a change under `.claude/`. The file starts in observe mode, where the check shows what the policy would decide and Claude doesn't approve until Sana enforces it. Observe mode is billed.